Admins and compliance teams looking for further detail on programmatic audit logging for the Claude Platform are pointed by Anthropic to its Trust Center. The announcement of March 30, 2026 outlines the activity feed, the two tracked activity categories and the steps to get started, then closes by naming the Anthropic Trust Center as the place to read the documentation for the Compliance API.